A bug raised in an engineering thread can go from discussion to pull request while the team watches in that thread. Claude reads the code, writes the fix and posts an update on every step where the bug was first mentioned. The pull request is opened under Claude's own account. This Claude Tag workflow requires the codebase to be connected to the channel, which an admin does.